**Setting up a brand-new Claude Enterprise org. What are the defaults for code execution, and which controls do owners get?**

A new Enterprise organization has code execution and file creation enabled by default, so Claude can run code and generate files from the start. Network access is the opposite: the Allow network egress toggle is off until an owner enables it. Owners manage everything in Organization settings > Capabilities. The Code execution and file creation toggle disables or enables the feature for the organization. Owners can also turn on network access and configure its controls, including domain whitelisting, which means listing the specific domains Claude may reach. Note that these defaults are stated for new Enterprise organizations.